An upload streamed from an iterator, or a block of `bytes` that must be transmitted exactly as it is, cannot travel in the `body=` argument when using the `anthropic` Python SDK 1.x. Whatever `body=` receives is turned into JSON, on each of the client's low-level methods: `get`, `post`, `put`, `patch` and `delete`. The argument meant for such data is `content=`.

```python
client.post("/v1/example", content=b"raw payload", cast_to=httpx2.Response)
```